Giving slides, docs, reports or an HTML landing page a set of colors and fonts is the job of a skill that Anthropic publishes on GitHub. Ten ready-made themes come with it, each applicable to any artifact, and a new theme can be generated on the fly as well. The skill is called theme-factory, and its instructions for Claude are in `skills/theme-factory/SKILL.md` in the anthropics/skills repository.